One stoppage can be described twice, once by a diagnosis record and once by a downtime row in the manufacturing execution system (MES), yet the production report should show it as a single row. The two are paired when they share an `asset_id` and their `started_at` falls within the same shift, and the diagnosis fields are attached to that row. With no matching MES row, the diagnosis record becomes the row by itself and the output states this. This "asset plus start time" rule belongs to `breakdown-to-next-report` in Anthropic's Claude for Manufacturing plugin.